Step 3 of the clinical-trial-protocol skill in Anthropic's anthropics/healthcare repository writes protocol Sections 6-7 from three kinds of data. The intervention metadata supplies the intervention's type, name, classification and regulatory status. The clinical research summary from Step 1 supplies similar trials, dosing information and safety profiles. The existing protocol draft supplies the study design, endpoints and schedule of activities. Structure and regulatory requirements come from the template selected in Step 2, and the quality principles are comprehensive over brief and specific over generic.